**An archived memory store isn't deleted by Terraform**

After a teardown of Claude Managed Agents setup with the Anthropic Terraform provider, expect environments, vaults, vault credentials and memory documents to be deleted, provided deletion protection didn't stop `terraform destroy` with an error. Their beta resource types are `anthropic_beta_environment`, `anthropic_beta_vault`, `anthropic_beta_vault_credential` and `anthropic_beta_memory`. Memory stores carry a condition the others lack: destroy deletes the store only when it hasn't been archived. That conditional behavior belongs to `anthropic_beta_memory_store`.